**`workflow_run_id` is null on every `session.thread_created` I get. Misconfigured?**

Probably not. In a Claude Managed Agents (beta) multiagent session, the session stream emits `session.thread_created` whenever a new thread is created. The event carries `session_thread_id`, `agent_name` and `workflow_run_id`.

That last field has a value only when the thread belongs to a dynamic workflow run, the mechanism suited to work with many pieces, such as hundreds of documents. For those threads it holds the run's id. For every other thread, such as a subagent the coordinator delegated to directly, it is `null`. A stream full of nulls tells you that none of the threads created so far belong to a workflow run.